# Troubleshooting: the "Can't reach" banner in Claude Desktop on 3P

**Symptom.** Claude Desktop on 3P (third-party inference) shows a "Can't reach" banner that names a host.

**Meaning.** The app got no response from that host. On a network with a proxy there are three usual causes: the proxy resolved for the host is unreachable, it demands a sign-in that the app cannot perform, or it doesn't allow the host.

**First steps.**

1. Select **Copy report for IT** on the banner to capture the details.
2. Confirm that the device's OS proxy settings, or the pinned key (a proxy or PAC script fixed through managed configuration), point at a reachable HTTP proxy.
3. Confirm that the proxy allows your inference host.

**Finding the proxy in effect.** Open `main.log` in the app's logs directory. A device with a pinned key writes this at startup, or the variant `pinned to PAC script at …`:

```text
[egress-proxy] pinned to fixed proxy at proxy.example.com:8080; OS proxy settings ignored
```

The proxy passed to the agent, the Claude Code engine that runs sessions, is logged the first time and again on every change:

```text
Resolved system proxy for Code sessions: http://proxy.example.com:8080
```

Three further lines explain unexpected routing:

| Line | What happened |
|---|---|
| `Keeping system proxy` | The OS answer was direct, SOCKS, or missing, and the last proxy was reused. |
| contains `handing out no proxy` | A local Code session was given no proxy. |
| `Skipping SOCKS proxy entry` | The OS answered with a SOCKS proxy. |